Looking through the proposed test prompts for his menu-costing skill, a restaurant owner spots one that is labeled wrong and another that nobody in a kitchen would type. He wants to fix both and hand the list back.

The review page used by the skill-creator skill, in Anthropic's claude-plugins-official GitHub repository, allows this. On that page, built from `assets/eval_review.html`, he can edit queries, toggle should-trigger (the flag saying whether a prompt ought to invoke the skill), and add or remove entries. Clicking "Export Eval Set" downloads the result to `~/Downloads/eval_set.json`. If several copies exist, such as `eval_set (1).json`, skill-creator tells Claude to check the Downloads folder for the most recent version.

Skill-creator gives the reason for the review directly: "This step matters — bad eval queries lead to bad descriptions."